Tomasz, a controller at a venture fund, needs the average bill size and the number of bills across everything his team manages. He is wary of asking an AI for it, because a rough guess is useless in a figure he has to stand behind.

The listing for Ceviche MCP speaks to that concern. Ceviche is a finance operations platform for venture funds and fund administrators, and Ceviche MCP gives Claude read-only access to a team's books in it. Among the things a user can ask for, the listing names "Totals, counts and averages across the whole team's books, computed by Ceviche rather than estimated."

By Ceviche's description, then, the arithmetic is done by Ceviche itself. Tomasz can ask Claude for the count, the total or the average in plain language, and the figure comes from the platform's calculation.